**Q: I run long tool loops with the tool runner in Anthropic's Python SDK, and I keep seeing "compaction" mentioned. When did support for it show up, and is there a helper on the runner?**

Support came in two steps, three days apart. Version 1.6.0 (2026-09-15) added the API pieces: a compaction parameter and signed compaction blocks, in an entry marked beta. Version 1.7.0 (2026-09-18) then added the helper you are asking about, a `compact_before_next_turn()` method on the tool runner.

If your project is pinned to 1.6.0, it has the beta compaction parameter and signed blocks but predates `compact_before_next_turn()`, which arrived in 1.7.0.